**Typing the app's name into every request**

Marisol, a catering assistant, linked Instacart and Spotify to Claude last month. Since then she has opened each message with "using Instacart" or "with Spotify," assuming that Claude would otherwise forget the apps were there.

She can drop the habit. These are connected apps, meaning outside apps that a person has linked to Claude, and they don't have to be requested by name each time. Claude follows what Marisol is asking about in the conversation, and when one of her connected apps fits the task, Claude can bring it up on its own. A plain request for help putting a dinner together is enough for Claude to suggest Instacart in the thread. The condition is that the app has been connected first. Connected apps work on Claude, Claude Desktop, and Claude for iOS/Android.